**Decision guide: is a planned project really modernization?**

These checks draw on Anthropic's guide "The Code Modernization Playbook" and use its criteria.

**If the plan throws out the existing business logic,** the playbook advises against it. Discarding decades of refined logic is, in its words, "wasteful and risky." Modernization instead means thoughtfully transforming how that logic lives in the infrastructure.

**If the plan only moves the system elsewhere,** it is a "lift-and-shift" migration. The playbook says such migrations promise quick wins but relocate the problems, and do so at a not insubstantial cost.

**If the plan addresses a single kind of change,** compare it with the playbook's three interconnected pillars, which successful teams tend to focus on. Architecture transformation covers how systems are structured, technology stack modernization covers what technologies power them, and development practice evolution covers how people work with them.

**If teams keep building custom solutions for common problems,** examine the stack. Modern stacks come with rich libraries, comprehensive tooling and active communities that reduce the need for such work. The playbook gives two cases: a move from C to Java opens access to thousands of open-source libraries, and a move from proprietary systems to Python unlocks data science and machine learning capabilities.

**If the organization is a manufacturer running proprietary automation code,** the playbook's warning is vendor lock-in, which prevents Industry 4.0 adoption and smart factory initiatives. Systems made for isolated production lines cannot integrate with modern enterprise planning and optimization tools, and predictive maintenance stays out of reach without real-time production data.